`axt-verify` should be upgraded on the switch date, the day Anthropic replaces the ECDSA signing key of the Access Transparency log (beta) with a new key. A release that does not carry the key in use fails with exit status `1`. Running the matching release clears the failure. Anyone maintaining a custom verifier works to an earlier deadline: add the new fingerprint and its switch date before that date arrives.